Two developers at a used-textbook exchange disagree about "the token" in their GitHub Actions job that calls the Claude API. One says it dies in five minutes; the other says the SDK keeps renewing it. Each is describing a different credential.

Workload Identity Federation (WIF) involves two tokens. The first is the identity token that GitHub issues to the job, and it expires roughly 5 minutes after issuance. The second is the Anthropic access token that authorizes Claude API calls. The Anthropic SDK gets it by exchanging the GitHub token on first use, caches it, and refreshes it automatically before it expires.

The two meet again at refresh time, when the SDK rereads the GitHub token from the file named by `ANTHROPIC_IDENTITY_TOKEN_FILE`. If the job runs longer than the Anthropic token's lifetime, the workflow has to keep that file current by fetching a fresh GitHub token.